`ultracode`, as a Claude Code settings key, has Claude plan a workflow for each substantive task without being asked. Two related keys exist. `workflowKeywordTriggerEnabled` lets the word `ultracode` in a prompt start a workflow, and setting it to `false` lets you type that word without starting one:

```json
{
  "workflowKeywordTriggerEnabled": false
}
```

`workflowSizeGuideline` sets the agent count that Claude aims for in dynamic workflows. All three keys go in any settings file: user, project, local or managed.